`managedSourcesBehavior: "merge"` (Claude Code v2.1.242 or later) combines an organization's managed settings sources, treating lists and locks differently. List keys, such as `permissions.allow` and `sandbox.network.allowedDomains`, combine entries from every source. Lock keys, which are boolean or enum restrictions such as `allowManagedPermissionRulesOnly`, `permissions.disableBypassPermissionsMode`, `availableModelsMatch` and `crossSessionInbound`, take the strictest value that any source sets. When no source sets a strict value, a looser value applies only if it comes from the highest source. Restriction allowlists such as `availableModels` follow a separate rule and are not combined.